# Case study: an Amazon Bedrock user of Enterprise Frontier Safeguards considers HIPAA readiness

A company already uses Enterprise Frontier Safeguards (EFS), which is in beta, on Amazon Bedrock. It has no Legacy Zero Data Retention (ZDR). It needs a Business Associate Agreement (BAA) for workloads with protected health information (PHI), and it also wants EFS on Claude Platform.

**The effect on Bedrock.** HIPAA readiness needs a BAA with Anthropic. With a BAA, EFS is not currently available on Amazon Bedrock, and the same is true of Claude Models on Google Cloud (Google managed). Since the company already runs EFS on one of them, it asks its Anthropic account team before turning on HIPAA readiness.

**The rejected layout.** One proposal keeps a single Claude Platform organization with an EFS workspace beside a PHI workspace. It fails. EFS is not a HIPAA-eligible service and falls outside the BAA, so no PHI may go to a workspace that uses it, and a neighboring workspace is not enough separation. Accepting the terms gives access only to organizations that don't process PHI, whether or not a BAA exists.

**The layout that fits.** Without Legacy ZDR, two organizations are used:

| Organization | Contents |
| --- | --- |
| First | EFS, with no PHI in any workspace |
| Second | PHI workloads, with HIPAA readiness turned on and no EFS |

**The confirmation.** In the Verification Portal (https://portal.anthropic.com), the company confirms which organizations don't process PHI, and here that is the first one only. Creating or linking an organization in the portal usually includes that confirmation, so those actions need the same care as an explicit answer.